**Stored file IDs that go stale after a save**

An integration that records project file IDs on Monday and fetches them on Tuesday can hit a 404 for a file that still exists. This happens with Claude's new projects experience, where a project is one ongoing conversation that Claude coordinates. Saving a file there replaces its ID, and the Claude Enterprise Compliance API stops resolving the old one. Rather than marking the file as deleted, fetch its latest ID with a fresh call to List project attachments.